A freelance outbound consultant found a finance director who is not in his client's workspace. He asks Claude for three icebreakers and a guess at whether she controls the budget, but the output has only her role and her company's basics.

That limit is written into the contact-research skill in the Common Room plugin (anthropics/knowledge-work-plugins): "Conversation starters, persona inferences and engagement assessments need real signals; don't produce them from sparse data or Prospector." Prospector is where the skill looks up people not in Common Room, and it has no activity, scores or Spark research. Sparse data means a thin record, for example only name, title, email and tags.

In both cases Claude is told to leave out openers, inferred personas such as Economic Buyer, and judgments of engagement. The skill also says never to guess a persona from title alone.